A climbing-gym chain has hired a contractor for its class-booking assistant. Her job is to add the company's S3 bucket and run the check that makes it usable, and the chain's AWS owner is writing her permissions by hand.

The bucket is for Enterprise Frontier Safeguards (EFS), in beta on Claude Platform on AWS, which needs a bucket that the customer owns. In a custom IAM policy, those two steps map to two `aws-external-anthropic` actions, each allowed on `Resource: "*"`:

- `RegisterAccountExternalStorage` lets her connect a storage destination, the entry in the Claude Console for the bucket.
- `ActivateAccountExternalStorage` lets her run **Test setup** in the Claude Console.

The second action matters because workspaces can use the bucket once **Test setup** passes. These two are only part of what EFS setup requires; the custom policy needs the remaining setup actions as well.